# Questions and answers: expanding a Claude Tag deployment

These answers draw on Anthropic's Claude Tag guide for startups (November 13, 2026), which reports how eight startups use Claude Tag, the product that lets a team tag @Claude in Slack and steer tasks together.

**How can a team find its next use case?**
Ask Claude. The guide recommends tagging it with two questions: what it has learned about the organization, and which use cases it would expand to.

**Has anyone built a rollout that way?**
Moritz, an AI-native law firm, did. Co-founder and CTO Stefan Mandaric requested recommendations for every team. Fifteen minutes later, Claude had gone through the firm's Slack channels, Linear issues, Notion SOPs, Drive and Metabase dashboards and had published 25 use cases. In Mandaric's words: "18 of 25 worked with no further setup. That became our rollout plan."

**What did an expansion in progress look like?**
Valence, which offers the AI coach Nadia to large employers, was still building out its reporting uses as of November 2026. It was setting Claude up to brief the team ahead of each quarterly business review, covering customer health, open deals, blockers and next steps. It was also working on a more seamless handoff from sales to customer success. According to principal AI engineer Sameer Bansal, a closed deal leads Claude Tag to assemble the handoff from the deal history, calls and contract. The handoff covers who's who, what was promised, what's customized and what's still open, and customer success reviews it before kickoff.

**Is speed the main thing that surprised these teams?**
Not always, the authors concluded. Claude often turned up something that no one had asked it to look for. At other times the surprise was its restraint, or an unexpected exchange.